# Connecting an MCP App to Claude Desktop

An MCP App, the interface that Claude displays for a tool call, has to establish communication with Claude Desktop explicitly. In vanilla JavaScript that step is a call to `app.connect()`. In React it is the `useApp()` hook. Until the connection exists, event handlers such as `app.ontoolinput` and `app.ontoolresult` are not invoked.

This step deserves attention because the most common problem in MCP App development is an app that stays invisible beneath a tool call that displays normally. Two causes usually account for it: a missing `app.connect()` call, or an iframe whose height is zero.

Order matters as well: register handlers before connecting. In vanilla JavaScript, the developer creates the `App`, assigns the handlers, and connects last:

```javascript
import { App } from "@modelcontextprotocol/ext-apps";

const app = new App({ name: "My App", version: "1.0.0" });

app.ontoolresult = (result) => {
  // Handle tool results
};

await app.connect();
```

React code imports from the `/react` entry point instead. The `useApp` hook takes care of connecting automatically, and handlers are assigned in its `onAppCreated` callback:

```javascript
import { useApp } from "@modelcontextprotocol/ext-apps/react";

function MyComponent() {
  const { app } = useApp({
    appInfo: { name: "My App", version: "1.0.0" },
    capabilities: {},
    onAppCreated: (app) => {
      app.ontoolresult = (result) => {
        // Handle tool results
      };
    }
  });
}
```

Note the difference in how the two versions identify the app. The vanilla constructor receives `name` and `version` directly, while the hook receives them inside `appInfo`, next to `capabilities`.